# Worked example: a Claude Code plugin archive whose digest doesn't match

Dana publishes `my-plugin` for Claude Code as a zip file. Its entry in her marketplace, the catalog users install from, uses an `archive` source with a `sha256` pin, which is the digest the downloaded file must have. She rebuilds the zip and uploads it to the same URL without touching the entry.

Ravi then installs the plugin. Claude Code downloads the file, finds that its digest differs from the pin, and stops with `Plugin archive integrity check failed`, the expected and actual digests, and `The archive was not installed.` His plugin cache is unchanged.

Three causes can produce this mismatch: the file changed after the pin was computed, the author entered the wrong digest, or the URL serves a different file than the one pinned. Ravi can't edit the entry, so he refreshes the catalog in a session in case it has been corrected:

```text
/plugin marketplace update <name>
```

The retry fails with the digests still disagreeing. At this point the installer's step is to ask the marketplace owner which file they pinned before installing, so he writes to Dana.

Dana first confirms that the URL serves the file she intends. Then she recomputes the digest:

```shell
shasum -a 256 my-plugin.zip
```

In PowerShell the equivalent is:

```powershell
Get-FileHash -Algorithm SHA256 my-plugin.zip
```

She puts the result in the entry's `sha256` value. Ravi refreshes the marketplace once more and retries the install.